**Q: Walk me through the dollars. How did $0.142 a task become $0.055?**

Two steps did it in Anthropic's first tau2-bench retail search (September 6, 2026), driven by the Claude API skill's `hillclimb` configuration-search command with prompt caching on. The start was Claude Opus 5 at default effort: $0.142 USD per task, 76.0% passed.

1. Effort set to `low` on Claude Opus 5 brought the cost to $0.119 USD, 17% cheaper. Usage data showed output tokens down 34% while the number of calls stayed flat.
2. Switching to Claude Sonnet 5 at `low` brought it to $0.055 USD, 61% below the start, with 75.4% passed.

These costs count the agent's and the simulated user's tokens at list prices and exclude the judge. Both models are earlier versions.